The payroll-prep skill in Anthropic's Small Business plugin takes pay rates from the payroll record and never from the timesheet. The rule holds for both payroll systems it reads: with Gusto, rates come from Gusto, and with QuickBooks Payroll they come from the payroll record there. The skill gives its reason in one line: "A rate written on a paper timesheet is a note, not a record."